The Salesforce MCP Server, offered in Beta through the Salesforce Headless 360 plugin in the Claude marketplace, has a set of uses aimed at knowledge workers. Its listing says these users can ask about pipeline, summarize cases, create campaigns and draft updates. They can also reason across accounts, opportunities and more. The listing describes all of this work as "grounded in real Salesforce data."